All checks pass, and a QA lead is asked to sign off on launching the shopping agent on the company's cloud provider. She wants to know whether passing tests prove that the agent has actually talked to that cloud.

They do not. In Anthropic's commerce-agents repository, `tests/test_platform_seams.py` constructs each platform client with placeholder credentials and checks that both Messages API runtimes bind it. It also checks that each platform environment reaches `ClaudeAgentOptions` in both SDK runtimes. Separately, `scripts/verify_all.py` runs both deploy dry runs. These checks cover the wiring only: no test holds cloud credentials, so no live platform conversation runs in the suite. The deployment guide advises running one on the target platform before relying on it, so she schedules a live conversation there ahead of sign-off.